"Deploying AI from pilot to production" is an article that Anthropic published on September 14, 2026, in the Perspectives category and under the product Claude Enterprise. It introduces a guide of the same subject written with Accenture. The guide shares seven considerations for taking enterprise AI from pilot to production, along with the decisions that leadership needs to make to get there.